`root-cause-capa`, a skill in the Claude for Manufacturing plugin, reads lots and material receipts from the plant's ERP (enterprise resource planning) system, either NetSuite or Infor M3. When the ERP is unavailable, that lot and material-receipt evidence is missing. As a result, a supplier-caused determination, the claim that a vendor caused the defect, usually cannot be reached. The skill tells Claude to say so and not to reach the determination on weaker grounds.